**Disabling a scheduled job in Claude Tag**

```text
@Claude disable the daily digest job.
```

This prompt stops a routine, which is a scheduled job that Claude Tag runs in a Slack channel. It works because it names which job to turn off, here the daily digest; substitute the name of whichever job should stop. Disabling is open to any member of the channel and does not require an admin.